**If I hand Claude a pile of raw data, what comes back?**

Through Claude's file creation feature, announced by Anthropic on September 9, 2025, raw data can come back as polished outputs. Anthropic lists four things those outputs include: cleaned data, statistical analysis, charts, and written insights that explain what matters in the data. Anthropic calls this use "Turn data into insights" and gives it as one of several examples of what Claude does when it creates actual files from a user's instructions.